Mei-Ling's team has a parser that is already compiled to WebAssembly, and she doesn't want to rewrite it in JavaScript just to use it in a Claude Code mod.

She doesn't have to. The mods API, passed to each hook as `$`, includes `$.wasm.compile`, which turns a file into a module that the mod then passes to `WebAssembly.instantiate`:

```javascript
const module = await $.wasm.compile('./engine.wasm')
const instance = await WebAssembly.instantiate(module)
```

Three conditions apply. The file can be up to 64 MiB. The path has to be a string literal, and it is relative to the calling file, unlike `$.fs` paths, which resolve against the working directory of the session or subagent. Finally, `$.wasm` requires Claude Code v2.1.326 or later, so Mei-Ling asks teammates to run `claude --version` before they try the mod.